Dele coordinates events for a conference venue. He tried to bring Claude into a new Slack channel and configure it in the same call, received an error, and now wonders whether anything happened at all.

The response from the beta Claude Tag API was HTTP 400 with the error code `slack_channel_set_up_settings_refused`. It tells him the request got halfway: the channel was set up, and the `settings` he sent were refused afterwards. The channel remains set up, with every setting unset. Its identifier, which starts with `slch_`, is in the `slack_channel_id` field of the error's details.

Dele therefore has no set-up left to redo, only configuration. He corrects his values and sends them to the Update Slack Channel endpoint, using that identifier as `{id}`:

```
POST /v1/organizations/claude_tag/slack_channels/{id}
```